Alternative-investment holdings and fund data reach Claude through iCapital and CAIS. A structured estate plan and balance sheet come from Wealth.com. For financial planning, the Strategic Advice Manager engine is Conquest Planning's contribution, while a household's goals, net worth and probability of success are drawn from MoneyGuide. The tax effect of shifting a client's holdings into a new portfolio can be evaluated with J.P. Morgan Asset Management's 55ip. Each of these connectors is listed for Claude for Financial Advisors, Anthropic's plugin for Claude Cowork.